Claude in Microsoft Foundry is deployed through the Azure tools and workflows that developers already use. Software development kits (SDKs) are offered for Python, TypeScript and C#. Anthropic's list of these three ends with "and more," so it is not presented as complete. On the Claude in Microsoft Foundry page, Anthropic gives this feature the heading "Familiar workflows."